**When forking a Remote Control session from claude.ai fails**

Forking a Remote Control session from claude.ai makes Claude Code start a background session on your own machine to run the fork. If that startup can't be completed, the original session carries on running, so the remedy is to go back to it and repeat the fork once it has become idle. You learn of the failure from a notice in the fork's transcript: `This forked session could not be started. Fork the conversation again to retry.`